**So Anthropic proved that going back and forth with Claude makes you more critical of its answers?**

Not proved. The relationships reported in Anthropic's AI Fluency Index (February 2026) are correlational. In its Claude.ai sample, conversations with iteration and refinement were 5.6x more likely to involve users questioning Claude's reasoning, but the report states that it doesn't know whether one behavior causes another. Both could reflect a common underlying factor, such as the complexity of the task or the user's preferences. Whether encouraging iterative conversations leads to greater critical evaluation is a causal question that Anthropic listed as something it aimed to explore in later work.